`inference.foundry.resource` (`CMA_INFERENCE__FOUNDRY__RESOURCE`) is the name of the Foundry resource that a self-hosted Claude Managed Agents server calls with the `foundry` provider. By default, calls go to this address:

```
https://<resource>.services.ai.azure.com/anthropic
```

The alternative setting, `inference.foundry.base_url` (`CMA_INFERENCE__FOUNDRY__BASE_URL`), reaches the resource at another address, such as a proxy. Its URL ends in `/anthropic`. Set one of the two settings and never both.